The Shop plugin for Claude, which recommends products in response to a user's search, has three tools named for the catalog and its products: `search_catalog`, `lookup_catalog` and `get_product`. Its tool list on the Claude marketplace also includes `search_orders`, named for orders, and `get_account`, named for the account. These five sit alongside the plugin's cart, checkout and spend-request tools.